**Question:** Claude Code sandbox on a Mac, custom MITM proxy set through `httpProxyPort`. `gh` and `terraform` can't verify TLS certs. Fix?

**Answer:** Look at the `sandbox.enableWeakerNetworkIsolation` setting, added in Claude Code 2.1.69 (March 5, 2026). It was introduced for this exact case: it allows Go programs such as `gh`, `gcloud` and `terraform` to verify TLS certificates when you use a custom MITM (man-in-the-middle) proxy with `httpProxyPort`.

The setting is macOS only, so it fits your machine but doesn't apply on other operating systems. If you can't get it to take effect, run `claude --version` and make sure you have 2.1.69 or later.